Kepler's plugin for Claude handles model-building requests as well as questions about public company financials. When a user asks for a financial model, the plugin returns downloadable Excel workbooks along with its sourced figures, which the marketplace listing says are traced to document, page and line item. The listing illustrates this kind of request with the prompt "build a 3-statement model for NVDA."